**A teammate says every Claude call from our OpenAI client needs a `thinking` block or the model won't think. We use `claude-opus-5-6`. True?**

Not for that model. Through Claude's OpenAI SDK compatibility layer, Claude 5 and later models and Claude Mythos Preview have thinking on by default, so you omit the `thinking` field. An ordinary Python request is enough:

```python
import os
from openai import OpenAI

client = OpenAI(
    api_key=os.environ.get("ANTHROPIC_API_KEY"),
    base_url="https://api.anthropic.com/v1/",
)

response = client.chat.completions.create(
    model="claude-opus-5-6",
    messages=[{"role": "user", "content": "Is 391 a prime number?"}],
)
```

Your teammate's advice fits the other models, such as Claude Sonnet 4.6, where you turn thinking on with `{"type": "enabled", "budget_tokens": N}`. Either way, responses from this layer don't contain the thinking itself.